**Why part of a Claude artifact fails for an invited guest**

When a person from another organization opens your Claude artifact and a connector-backed part doesn't run, that is expected for people invited by email. Anything relying on your connectors is unavailable to them, and anything relying on Claude may also fail. The case where an invitee can put Claude to use is a doc or a sheet: there they ask their own Claude to help, limited to the access they were granted. Inviting by email is in beta for Pro, Max, Ultra, Team, and Enterprise plans.